Priya leads a hands-on afternoon for her engineering team using an agent she added to the anthropics/agent-sdk-workshop repository. Last time, people ran it once, watched it finish, and sat waiting because nobody knew what to change next.

The "What to tinker with" heading in the repository's agent README template is where an author lists things to try. It has three subsections:

- "Component selection" suggests adding a sub-agent or removing a tool category and observing the result.
- "The system prompt" names specific things to tune in the agent's instructions.
- "Good test prompts" offers requests to send the agent, from easy to hard.

Priya fills in all three with details from her own agent, an inbox sorter for a support team. Her colleagues then have parts to swap, instructions to edit and requests to test with.